**Worked example: counting the Navan plugin's tools by prefix**

*Problem.* The Claude marketplace page for the Navan plugin shows 24 tool names. Sort them by prefix and determine which group is the largest.

*Step 1: identify the prefixes.* Four occur in the list: `company___user_`, `expense___admin_`, `expense___manager_` and `expense___user_`.

*Step 2: count the small groups.* Two names start with `company___user_`. Three start with the manager prefix:

- `expense___manager_searchTransactions`
- `expense___manager_getTransactionDetails`
- `expense___manager_updateTransaction`

A single name, `expense___user_attachReceiptToTransaction`, starts with `expense___user_`. These groups add up to 2 + 3 + 1 = 6.

*Step 3: count the admin group.* The remaining names all start with `expense___admin_`. Six of them concern transactions and their receipts, and six concern cards, purchase cards and purchase card requests. The last six divide into two sets of three.

The spend and funding set consists of:

- `expense___admin_summarizeSpend`
- `expense___admin_listSpendAnalysisOptions`
- `expense___admin_listCreditLineFundInformation`

The user and policy set consists of:

- `expense___admin_readUser`
- `expense___admin_readUsers`
- `expense___admin_readUserPolicy`

The admin total is 6 + 6 + 3 + 3 = 18.

*Step 4: check and conclude.* Adding the two subtotals gives 18 + 6 = 24, which matches the number of names on the Navan page. The `expense___admin_` prefix accounts for 18 of the 24 listed tools, or three quarters of them, so it is the largest group. The manager group follows with three tools, the company group has two, and the `expense___user_` group has one.